Bucket registration is the Admin API step that tells Anthropic which Google Cloud Storage bucket you plan to use for customer-owned storage in Enterprise Frontier Safeguards (beta). With that information, the Claude Console can fill in your Terraform commands. The step produces an External Storage, which is Anthropic's record of the bucket and is labeled a storage destination in the Claude Console. Nothing is created in Google Cloud; building the bucket is the Terraform file's job.